Setting `advisor` to `{"type": "disabled"}` in the `multiagent` block of an agent update removes the advisor, the model that the primary thread consults, from a Claude Managed Agents (beta) agent. For an agent whose type is already `multiagent_20261001`, any setting absent from the update retains its stored value, so `subagents` and `workflows` don't have to be sent again. The same rule means that omitting `advisor` leaves the advisor in place.

```json
{
  "multiagent": {
    "type": "multiagent_20261001",
    "advisor": { "type": "disabled" }
  }
}
```